A developer of a real estate listing writer is drafting a checklist for bringing his company's own encryption key to a Claude Platform workspace. The organization currently has Anthropic store no prompts or responses, and he can't tell at what point the workspace's retention changes or where any terms get accepted.

His organization is on legacy zero data retention (Legacy ZDR), and he is setting up customer-managed encryption keys (CMEK). He starts by choosing his CMEK setup page. Its attach step holds three actions: switching the workspace to Standard data retention (30 days), attaching the key, and accepting the data retention terms.

The switch is needed because CMEK and Legacy ZDR can't share a workspace on Claude Platform. His checklist should also record that retention can't be turned off for that workspace once the key is attached.